Leila administers a shared gateway and a Model Context Protocol (MCP) server for a university's research groups. Some tools copy many arguments into HTTP headers, and she wants a cap that suits her hardware. She isn't sure the protocol lets her set one.

It does. Under SEP-2243, the header mirroring proposal for MCP's Streamable HTTP transport created 2026-02-04, servers, intermediaries and clients MAY each independently impose limits as appropriate for their deployment. A limit can cover individual header size, total MCP header size or the number of custom headers, meaning those declared with `x-mcp-header`. The proposal supplies no number, so the values are Leila's choice.

One expectation comes with that freedom: servers SHOULD document any limits they impose. She picks her caps, enforces them, and publishes the server's limits for the groups that connect. As SEP-2243 is Final, the current MCP specification holds the authoritative wording.